A developer who wants much better results from a Claude API prompt and has to choose where to put editing effort should look at the very top. One part of the request frames all the text that follows, and improving it can change output quality dramatically. Anthropic's Claude Academy course "Building with the Claude API" identifies that part as the prompt's first line and ranks it above every other part in importance.